Amara is moving a publishing house's desktop Claude setup into the browser, and she works through her checklist of keys one at a time. One line stops her: she wants to set the company's name as a configuration value and can't find a way to do it.

This is a limit of the Enterprise Admin Console, where administrators edit the configuration of Claude Desktop on third-party (3P) through the **Desktop 3P** section of **Organization settings** on claude.ai. The console can't set keys that Anthropic fills in from the organization's settings, and the organization's name is one example. Amara can take that line off her checklist, since Anthropic supplies the value from the publishing house's own organization settings. She continues with the keys that do have a field in the console.